**Client settings for streaming structured outputs**

Streaming structured outputs from Claude asks two things of the client. Its idle timeout should be higher than 30 seconds, because the API sends `ping` events during a long pause and they can be 30 seconds apart. It should also read the stop reason from the `message_delta` event before using the output, since a refusal or the token limit can end a response early.